The "Continue this conversation?" prompt still appears in third-party (3P) Claude Desktop deployments for copied Code sessions and for any session copied by a version older than v5.11492.0. For most Chat and Cowork sessions copied since that release of 2026-11-12, the prompt was dropped, and the conversation picks up as soon as the user sends a first message. The setting that does the copying is `claudeAiImport.automatic3pImport`.